**Q: I assume the Windows Meeting SDK guides in the Zoom plugin for Claude apply the same way to every SDK release. Is that right?**

No. The documents in the `zoom-meeting-sdk-windows` skill are all based on one release, Zoom Windows Meeting SDK v6.7.2.26830. That skill belongs to the partner-built Zoom plugin in Anthropic's knowledge-work-plugins GitHub repository, and it covers the native C++ SDK for embedding Zoom meetings in Windows desktop applications.

The skill warns that a different SDK version may differ in three ways: the callback methods that you are required to implement, the error codes, and the API behavior. Compare your installed SDK version with v6.7.2.26830 before relying on a method list or an error table from these guides.